`claude_file_access_failed` is an activity type in the Compliance API activity feed, which is read with `GET /v1/compliance/activities`. It records that a user was denied access to a file in Claude.ai. The activity always includes `claude_file_id`, a string such as "claude_file_01HX..." that identifies the file. Two optional fields show the route the user took: `claude_artifact_id` holds the artifact the file was accessed through, if there was one, and `claude_project_id` holds the project, if there was one.